**Scope of the prefix check**

The prefix check applies per request on Claude Platform. Every request that sends thinking blocks back to a model with preserved thinking, for example Claude Mythos 5.1 or Claude Sonnet 5.6, gets one. It compares the content that came before each block, namely `system`, `tools`, and earlier messages. An application that calls no model with preserved thinking falls outside the check and has nothing to change because of it.